# Annotated commit: adding a token exchange to a self-hosted Claude Managed Agents server

**Summary.** Our self-hosted Claude Managed Agents server uses `inference.provider: gateway` with the `oauth_exchange` supplier. This commit makes it trade the signed assertion from our HTTP callback for a token at an OAuth endpoint.

```yaml
inference:
  credentials:
    supplier: oauth_exchange
    assertion:
      url: https://signer.example.com/assertion
      auth:
        type: bearer_file
        token_file: /run/secrets/signer-token
        ca_file: /etc/pki/signer-ca.pem
    exchange:
      token_url: https://idp.example.com/oauth/token
      grant_type: urn:ietf:params:oauth:grant-type:jwt-bearer
      client_id: agents-server
      scope: models.invoke models.stream
      auth:
        type: client_secret_basic
        secret_file: /run/secrets/idp-secret
      ca_file: /etc/pki/idp-ca.pem
      headers:
        X-Team: "platform"
```

**Required lines.** An exchange cannot go without `token_url` and `grant_type`. Because `exchange.auth` is present, `client_id` is required as well. On the callback side, `assertion.auth.type` is always required and accepts `mtls` or `bearer_file`.

**Two trust files.** Each `ca_file` points to a PEM file of certificate authorities. The one under `assertion.auth` covers the callback, and the one directly under `exchange` covers the token endpoint. Their nesting differs by one level.

**Optional lines.** `scope` separates scopes with spaces. `headers` is a file-only map whose values must all be quoted. We omit `encoding`, which leaves it at `form` (the other choice is `multipart`). We also omit `params`, the file-only map that holds up to 16 extra request parameters.

**Left unset on purpose.** `inference.credentials.assertion.forward_metadata` (`CMA_INFERENCE__CREDENTIALS__ASSERTION__FORWARD_METADATA`) would send the values of selected session metadata keys to the callback under `session.metadata` in the request body. Those values come from the API caller as written. We will enable the setting once the callback verifies them against our records.